Suppose a sandboxed Claude Code command reaches for a host that isn't on your allowed list. A denied domain, `strictAllowlist`, or the managed setting `allowManagedDomainsOnly` can turn it away first. If none does, the request is decided by the same control that rules on Claude's requests to run a command outside the Bash sandbox: your permission mode. That arrangement applies in either sandbox mode, and it still applies when no domains are allowed at all.